**Does listing federation issuers show the key and token settings too, or only names and URLs?**

It shows more than names. In the example response of the Claude API's List Federation Issuers endpoint (`GET /v1/organizations/federation_issuers`), the issuer includes these fields, excerpted:

```json
{
  "check_jti": true,
  "jwks": {
    "type": "discovery",
    "ca_cert_pem": "ca_cert_pem",
    "discovery_base": "discovery_base"
  },
  "jwks_polling_disabled_at": "2019-12-27T18:11:19.117Z",
  "max_jwt_lifetime_seconds": 0
}
```

The nested `jwks` object has `type` set to `"discovery"` and contains `ca_cert_pem` and `discovery_base`. The fields `check_jti`, `max_jwt_lifetime_seconds` and `jwks_polling_disabled_at` sit on the issuer itself, alongside `jwks` rather than inside it. The values shown are sample values.